**Q: Where do the MCP allow and block lists for Claude Code belong? I noticed they're accepted in ordinary user settings too, so does placement even matter?**

Placement matters if you want the policy enforced. `allowedMcpServers`, the allowlist of permitted MCP servers, and `deniedMcpServers`, the denylist of blocked ones, can sit in any Claude Code settings scope. For enforcement, deliver them through a managed settings source: server-managed settings, `managed-settings.json`, an MDM profile, or the registry.

Keep in mind that allowlist entries from all scopes combine, so users can broaden a managed allowlist in their own settings. Setting `allowManagedMcpServersOnly` to `true` in managed settings stops allowlists outside managed settings from counting.